# Agent Skills in the Claude API: What They Are and How They Run

An Agent Skill is an organized folder of instructions, scripts, and resources that extends what Claude can do. Through the Claude API, a developer can draw on two kinds: pre-built Skills that Anthropic supplies, and custom Skills that the developer creates and uploads.

Skills connect to the Messages API by way of the code execution tool, and they run inside the code execution environment. Two requirements follow from this. The request must list the code execution tool in its `tools` array, and the chosen model must be one that supports that tool. Beyond the tool, a developer needs credentials, either for the Claude API or for a cloud platform that offers Skills.

The origin of a Skill does not change how it is attached to a request. An Anthropic Skill and a custom Skill both depend on code execution, both are declared through the same `container` structure in the Messages API, and both execute in the same environment. What separates them is where they come from and who manages them: Anthropic builds and maintains its own Skills, while a developer uploads and manages custom ones through the Skills API.

For someone learning the feature, this means one request pattern covers both cases. After writing a request that loads a pre-built Skill, a developer can load a custom Skill by changing the values in the Skill's entry and leaving the structure alone.